An API key placed only in a `.env` file is not enough to provision the Slack × Claude Managed Agents bridge from anthropics/claude-quickstarts, since the provisioning command never reads that file. Authentication has to come from a login or from an exported variable:

```bash
ant auth login                  # or export ANTHROPIC_API_KEY
```

Either route satisfies `ant apply`, the `ant` CLI command that creates the quickstart's agent and environment.